**Troubleshooting: replacing an outdated token in Claude Managed Agents (PHP)**

*Situation.* You have a new token and need to put it where a Managed Agents session's old one was stored. The beta PHP SDK has two rotation calls, and the right one depends on where the secret is kept.

*First, locate the secret.* OAuth tokens for MCP servers are credentials inside a vault, the credential container that a session attaches through `vaultIDs`. A mounted GitHub repository is different: its token is the `authorization_token` on the `github_repository` session resource. A session working with GitHub can have both, with the GitHub MCP credential in the vault and the repository token on the resource.

*If it is a vault credential,* for example after a token refresh, update it by credential ID. That ID comes first, `vaultID` is a named argument, and `auth` states `type` again next to the fresh values.

```php
$client->beta->vaults->credentials->update(
    $credential->id,
    vaultID: $vault->id,
    auth: [
        'type' => 'mcp_oauth',
        'access_token' => 'xoxp-new-...',
        'expires_at' => '2026-05-15T00:00:00Z',
        'refresh' => ['refresh_token' => 'xoxe-1-new-...'],
    ],
);
```

*If it is a repository token,* list the session's resources to get the resource ID, then update that resource.

```php
$listed = $client->beta->sessions->resources->list($session->id);
$repoResourceId = $listed->data[0]->id;

$client->beta->sessions->resources->update(
    $repoResourceId,
    sessionID: $session->id,
    authorizationToken: 'ghp_your_new_github_token',
);
```

This snippet takes the first entry in the list, so confirm that it is the repository you mean when the session has several resources.

*Check the casing.* The repository token has two spellings. At session creation it is the array key `authorization_token`, and in the update call it is the named argument `authorizationToken`.